**Q: Where in the Zoom Windows Meeting SDK files can I see which features exist, and where's the interface for each one?**

The partner-built Zoom plugin's Windows Meeting SDK architecture guide, in Anthropic's knowledge-work-plugins repository, points to two places. All available controllers, the objects that expose meeting features, can be browsed in `SDK/x64/h/meeting_service_interface.h`, at lines 1103-1314. Each feature's own header is in the directory `SDK/x64/h/meeting_service_components/`, with file names such as `meeting_audio_interface.h` and `meeting_chat_interface.h`. The guide is based on Zoom Windows Meeting SDK v6.7.2.26830, so read that line range as belonging to that version. Its suggested next steps are to browse the controllers, pick a feature and find its header.